**Does Claude's adaptive thinking qualify for both HIPAA and zero data retention, or only one of the two?**

It qualifies for both on the `/v1/messages` endpoint, but the two statuses are worded differently. Adaptive thinking is the Claude Platform feature in which Claude determines, request by request, whether to reason before answering and how long to spend.

| Data handling item | Status for adaptive thinking |
| --- | --- |
| HIPAA | Eligible |
| Zero data retention | Eligible, with restrictions for Covered Models |

The Covered Models restrictions are attached to zero data retention, so check whether the model that you call is a Covered Model before you rely on that status. The HIPAA status is simply "Eligible."